**One blocked connector is gone, but its sibling still shows**

Marek administers Claude Code for an engineering department. He blocked a claude.ai connector by its name, and a second connector pointing at the same web address used to disappear along with it. After an update, developers report that the second one is visible again.

The setting involved is `deniedMcpServers`, the deny list for MCP (Model Context Protocol) servers. Claude Code 2.1.330 (November 20, 2026) changed its name entries: an entry that gives a name hides only the claude.ai connector with that name, not other connectors at the same URL.

Marek's choice depends on his goal. To hide one connector and leave the others at that address usable, a name entry is right. To block every connector at that address, he must deny the exact URL in `deniedMcpServers`.